**Practising eval-first iteration on a slide-deck agent**

Building an eval for an agent and then improving the agent against it is the exercise at the centre of one folder in anthropics/cwc-workshops on GitHub. The agent under test is a Claude Managed Agent that produces slide decks, and the work is hands-on. The folder is `eval-driven-agent-development`, and the workshop is titled Eval-Driven Agent Development. Anyone picking up these materials should know that they are unmaintained and that contributions to them are not accepted.